"New keys are live, so can we close the ticket?" writes a manager at an office-catering platform, ten minutes after a stolen token-signing key was replaced. The company's agents call a supplier's gateway that runs as several instances.

The ticket stays open. With agent identity on self-hosted Claude Managed Agents, receivers are the MCP servers or gateways that check agent tokens against published public keys. Each one accepts the leaked key until it gets the new key set, so publishing alone doesn't end the exposure. Ask every receiver's owner, including the supplier, to do three things. First, fetch or paste the new set now. Second, confirm that every instance dropped the leaked key. Third, revoke each session or credential that was issued for your tokens.